Approval before every lookup, whatever mode is active, is one control available to a VS Code user whose recent terminal commands and open tabs Claude can check. Shutting off access is another: it can be removed for terminal commands alone, for open tabs alone, or for the two together. According to Anthropic's December 13, 2026 changelog entry "Ask about your VS Code terminal," both controls are set through permission rules in the Claude extension for VS Code.